**Q: I assumed a skill Claude builds from my screen recording is a locked, special kind of thing. Would I have to re-record to change it?**

You wouldn't. A skill saved from a recording in Cowork in Claude for Mac appears in your skills list and works like any other skill. You can edit it, share it, and delete it on the same terms as a skill you wrote by hand.

Recording is simply another way to create the skill: you do the task on screen, Claude proposes a skill, and you save it after review. If a step needs adjusting later, edit the saved skill. The recording feature itself is available on the Pro, Max, Ultra, and Team plans.